**Local MCP servers work, but Remote Control and connectors don't**

If a Claude Code session reaches the MCP servers you configured locally, yet can't start a Remote Control session and doesn't fetch your claude.ai connectors, check how it authenticates. That combination matches the long-lived OAuth token meant for CI pipelines and scripts. Both restrictions come with the token set in `CLAUDE_CODE_OAUTH_TOKEN`, which is generated by `claude setup-token`.